# Roles and ARNs in the `anthropic_beta_bedrock_agent` resource

A Claude Managed Agents agent on Amazon Bedrock, managed through the `anthropic_beta_bedrock_agent` resource of the Anthropic Terraform provider, involves several identities that are easy to confuse.

The first is `execution_identity`, the IAM role in your account that a session of the agent can take when its create-session request names no role:

```terraform
execution_identity = {
  aws_role = { role_arn = "arn:aws:iam::111122223333:role/ExampleAgentRole" }
}
```

This role places no limit on the roles of the agent's sessions, since a create-session request is free to name a different one. It is also distinct from the execution role of the session's sandbox. Terraform cannot update the argument in place, so editing it destroys the resource and creates it again.

The second identity is the caller. Sending a role is possible only for a caller that signs in as an IAM role. Since the role is required, no other kind of caller can create an agent. The read-only attribute `created_by` records the caller that created the agent. It holds the same value on every version, and it is null when no creator was recorded.

The third is the agent itself. Its read-only `resource_arn` identifies the agent rather than any IAM role, never changes, and is null for an agent that was created without one.

Other read-only attributes track the agent over time. `version` begins at 1 and increments when an update changes the agent, `updated_at` gives the time that version was written, and `created_at` stays fixed at the creation of version 1. `archived_at` is null unless the agent has been archived.